**Core Maintainers' authority to archive an MCP extension**

Core Maintainers of the Model Context Protocol (MCP) keep the authority to archive an extension at any stage under SEP-3392 (Extension Lifecycle, created 2026-09-25). The power covers Experimental, Beta and Stable extensions. A reported vulnerability is one example of a reason to use it. SEP-3392 lists archiving among its security controls, since Experimental and Beta extensions otherwise iterate without Core Maintainer review.